A Claude Managed Agents agent begins at version 1, and modifying the agent increments that number. Terraform users can read the current value through the public beta Anthropic provider (`anthropics/anthropic`): in the `anthropic_beta_agents` data source, every agent returned in `items` carries it as the read-only Number attribute `version`.

```hcl
data "anthropic_beta_agents" "agents" {}

output "versions" {
  value = data.anthropic_beta_agents.agents.items[*].version
}
```